An engineer at a travel booking company builds a dashboard that shows how Claude behaves in each Slack channel. Several rows come back empty for the question of when Claude replies, and he wonders whether Claude is silent there.

The empty value is `reply_mode: null` in the Claude Tag API (beta, Claude Enterprise organizations only). It means that the channel stores no reply mode, the setting for how Claude takes part. In a read of what applies, made with `include_inherited` set to `true`, the source for that setting is `{"type": "default"}`.

Claude then uses `automatic`, reading the channel and replying when it can help, with two exceptions. A person may have chosen a mode in Slack that isn't stored, or attached the channel to an on-call setup before Claude's first use. A label such as "not stored" is more accurate for these rows than a fixed mode name.